Hannah, a sales manager, wants to find last quarter's client calls by topic and then open what each meeting left behind, and her administrator asks which permissions that takes. The scope table in the partner-built Zoom plugin's OAuth guide, in Anthropic's knowledge-work-plugins repository, maps three Zoom MCP scopes to this work. The scope `ai_companion:read:search`, in the AI Companion area, is needed for semantic MCP search; Zoom labels it as searching across Zoom Meeting, Zoom Chat and Zoom Doc and returning the most relevant results for the query. The scope `meeting:read:search`, labeled "Search and view meetings", is needed for the `search_meetings` tool. The scope `meeting:read:assets`, labeled "View a meeting's assets", is needed for the `get_meeting_assets` tool. Her administrator adds these to the General app, and Hannah approves them when she authorizes with her own Zoom account.